**Q: My syntax checker gives Claude's output full marks. That proves the code does what the user asked, right?**

No. A code grader, the part of a prompt evaluation that runs programmatic checks, looks at format compliance and valid syntax. Whether Claude solved the right problem is a separate criterion called task following, and it belongs to the model grader, a model that reviews the response and scores it. Task following means the response addresses the user's task and the code is accurate.

For example, if a test asks for a Python function that reverses a string and Claude returns a well-formed function that sorts a list, it will parse fine. The model grader is the one responsible for noticing that it misses the task, so an evaluation uses both graders together.